The platform team at a logistics firm plans upgrades months ahead. Their architect will adopt a Model Context Protocol (MCP) extension only if its behavior cannot shift between those planned upgrades.

He should look for a Stable extension as defined by SEP-3392 (created 2026-09-25). Its specification lives at `specification/stable/<name>` in an `ext-<area>` repository. Entering Stable requires a second Extensions Track SEP, after the one needed to enter Beta.

Protocol changes to a Stable MCP extension happen only when a new core protocol revision is released, so its behavior is fixed within a protocol revision. An Extension Maintainer, one of the maintainers listed in the repository's `MAINTAINERS.md`, approves those changes. Stable does not mean unchanging, so the architect should review the extension again whenever his team moves to a new core protocol revision.